**Q: Someone told me that putting an @ in front of a file in Claude Code is cheaper than just typing its name. True?**

Yes, according to Lydia Hallie's August 14, 2026 article on Claude Code sessions. When you @-mention a file, Claude Code attaches it directly to your message. If you only name the file, Claude has to fetch it with a Read call, the tool call it makes to open a file, and it may need a search first if it has to go find the file. The @-mention saves that Read call or that search. Since Claude Code sends the whole conversation again after a tool call, a saved call is also a saved request.